Creating a federation issuer (`fdis_...`) in Workload Identity Federation declares to Anthropic that JWTs signed by a given OIDC provider may assert workload identity for your organization on the Claude API. The issuer URL you enter has to equal the `iss` claim value in that provider's JWTs exactly. For GitHub Actions the value is `https://token.actions.githubusercontent.com`. Teams typically register one issuer per environment, so a production EKS cluster, a staging cluster, and GitHub Actions count as three.